**`token_lifetime_seconds`**

`token_lifetime_seconds` is a numeric attribute of an Anthropic federation rule, read-only on the `anthropic_federation_rule` Terraform data source. It gives the lifetime, in seconds, of access tokens minted via the rule. Minted tokens are subject to a cap, expressed in seconds:

```
max(60, min(this value, 2 × remaining assertion validity))
```

In the formula, "this value" is `token_lifetime_seconds`, so twice the remaining validity of the assertion can bring the cap below the configured number.